**Q: New to this. Our Claude Code metrics show the OS and architecture, but I can't tell which computer a session ran on. Did I break something?**

Your setup is behaving normally. Claude Code's OpenTelemetry export includes resource attributes (labels attached to exported metrics and events) such as `os.type` and `host.arch`, but it leaves out the machine's name and ID by default. To add them, set:

```bash
export OTEL_RESOURCE_INCLUDE_HOST=1
```

Claude Code then exports the machine's name as `host.name` and its ID as `host.id`. Weigh the privacy effect before you turn this on. Host names frequently include a person's name, and `host.id` is an identifier that persists for the machine. When the variable comes from managed settings, Claude Code displays no notice, so tell the people who use those machines.